A role or an approval rule in the Model Context Protocol (MCP) project should work the same way from one supported system to another. The condition covers supported systems, and the roles and approval requirements themselves are decided by governance. Consistent application of the same roles and approval rules is a success criterion written into the charter of the MCP Infrastructure Working Group.